**Explainer: two different meanings of "AWS" in CMEK setup**

Teams that run on AWS face an easy mix-up when they adopt customer-managed encryption keys (CMEK), the feature that lets Anthropic encrypt certain data at rest with a key held in the customer's own cloud. "AWS" can describe where the key lives, or it can describe which Claude product the organization has.

**Meaning one: AWS KMS as a key store you picked.** An organization on Claude Platform or Claude Enterprise has a free choice among three services: AWS KMS, Google Cloud KMS, and Azure Key Vault. Selecting AWS KMS leads to the general AWS KMS setup, which serves both products.

**Meaning two: Claude Platform on AWS as your product.** This product uses AWS KMS as well, but it comes with a CMEK setup of its own. The role needed for it is Admin.

**Telling them apart.** The Claude Console sidebar settles the question. If it displays **Account managed by AWS**, follow the Claude Platform on AWS setup and leave the general AWS KMS instructions aside.

Consider two companies that both keep their keys in AWS KMS. The first has Claude Platform with no such label in its sidebar. Its Organization Admin uses the general AWS KMS setup and accepts that a Claude Platform workspace with a key attached must retain data. The second company sees the label, so someone with the Admin role works through the Claude Platform on AWS setup instead.